Quality managers keep control charts, so a statement that a process "was drifting" is the claim they will test before any other. If the two charts disagree and the arithmetic cannot be shown, trust is gone quickly. That reasoning sits behind a rule in Anthropic's Claude for Manufacturing plugin: nothing in a pattern check is eyeballed. Control limits, comparisons between groups and run rules are all worked out in code, and Claude's part is to interpret the computed result and report it plainly. The rule belongs to the plugin's root-cause-capa skill.